**Detecting a credential-loading failure in scripts and the Agent SDK**

A script that runs Claude Code non-interactively with `-p`, or a program built on the Agent SDK, can recognize missing cloud credentials by a structured code rather than by message text. Versions earlier than v2.1.267 labeled this failure `server_error` or `unknown` and printed nothing but the detail after `API Error:`. Starting with v2.1.267, when Claude Code can't get usable credentials from the AWS provider chain or from Google application default credentials, the code is `cloud_credential_error`.